Claude Desktop connected to Claude for Government does not offer the same features to every user. Your organization's settings and your computer decide which ones you have, including web search, working in folders, and Code for software development. A colleague may therefore see something different from what you see. If a feature is missing for you, ask your organization's owner.